The starter handbook offer in the legal-clinic plugin's `cold-start-interview` skill (anthropics/claude-for-legal) applies when the professor did not upload a handbook or intake form. At the end of Part 5, the practice-area templates step, Claude is told to ask: "Want me to draft a starter clinic handbook and intake form from what you told me?" The drafts would reuse content already captured in the interview, namely supervision style, practice areas and jurisdiction, in a format the professor can edit and share with next semester's cohort.